Five items on one page give a small business owner a view of the week: how much cash there is, how last week's sales compare with the week before, what changed in the pipeline, which invoices are overdue, and three things requiring the owner's attention. Claude for Small Business assembles this page when asked "give me my Monday brief" or when the owner runs the workflow command:

```
/monday-brief
```